**Worked example: PingOne SSO for a Claude Team plan**

Mara is an Owner of her company's Claude Team plan and a PingOne Environment Admin. The company's domain is already verified, and she wants staff to reach Claude through single sign-on (SSO) with PingOne as the identity provider (IdP).

Her first stop is claude.ai/admin-settings/identity, the address for Team and Enterprise plans, where she starts the WorkOS setup flow, Claude's flow for configuring SSO. She leaves it open and brings up the PingOne admin console beside it.

In PingOne she navigates to Connections → Applications → + Add Application and selects "SAML Application." The name she gives it is "Claude," and she clicks "Configure."

For the SAML settings, Mara picks "Manually Enter." Two service provider (SP) details are needed, the ACS URL and the Entity ID, and she copies both from the open WorkOS flow. Information also travels in the other direction: she downloads PingOne's IdP metadata and uploads it when the WorkOS flow asks. Under Attribute Mappings she connects `email` to the PingOne Email Address attribute.

The next step in a full PingOne setup would be SCIM provisioning, but that option exists only for Enterprise plans and eligible Console organizations. Mara skips it, and her Team plan can use JIT (just-in-time) provisioning instead.

To finish, she goes to Populations and assigns the user population that should have access to Claude. She then enables the application and clicks "Save."